**I assumed `sub` was the stable way to identify an agent in tokens from self-hosted Claude Managed Agents. Is it safe to keep matching on it across an upgrade from 0.17.0?**

No. When you upgrade from 0.17.0 or earlier, the `sub` claim in agent tokens takes a different format, and a deny rule written for the old format silently stops applying. In any service that verifies agent tokens, match on `agent_id`, and add a match on `iss` if the service trusts several issuers.

Where a rule can't avoid `sub`, make it match both the current value and the new format, which ends like this:

```
/issuers/<tenant>/agent/<agent-id>
```

The `<tenant>` part is normally `default`.